**Questions a legal team asks before adopting `/ai-inventory`**

`/ai-inventory` is the EU AI Act inventory skill in the ai-governance-legal plugin of Anthropic's claude-for-legal repository.

*Can we start using it right after installing the plugin?*
Only once the plugin is configured. The skill's first instruction to Claude is to read the config at `~/.claude/plugins/config/claude-for-legal/ai-governance-legal/CLAUDE.md`. A missing file, or one with `[PLACEHOLDER]` markers left in it, leads Claude to point the user to `/ai-governance-legal:cold-start-interview`, the plugin's first-run interview.

*How much do we need to know about a system to log it?*
Five fields are mandatory: `name`, `owner`, `description`, `status` and `eu_nexus`, the last recording whether the system is deployed in, offered in or affects people in the EU/EEA. The rest may be deferred.

*Can systems that aren't live be recorded?*
Yes. The status field accepts `planned`, `in_development`, `in_production` or `deprecated`.

*Must we answer question by question?*
The Add flow normally asks for a single field at a time, but it also accepts a paste.

*What if the role and risk tier aren't settled yet?*
Claude offers the classification walk-through at the end of the interview, and the user may skip it. It can be run afterward with `/ai-governance-legal:ai-inventory classify <id>`, where `<id>` is the record's identifier.

*How do we see what is coming due?*
The list view is a compact table showing ID, Name, Owner, Status, EU nexus, Role, Tier and Next review. Counts by tier appear under it, along with a line giving the number of systems flagged for review within 30 days.

*Is there a way to narrow the view?*
When listing, Claude asks: "Want the full dashboard? Filter by status / tier / EU nexus / owner. Say the word."